A ceramics seller finds that her product photos vanished from a marketplace after a copyright complaint, and that the marketplace never gave her a chance to answer. She wants to know whom to blame for the silence. The takedown skill in the ip-legal plugin of Anthropic's claude-for-legal repository raises this in respond mode (`/ip-legal:takedown --respond`), which triages a received DMCA takedown. One assessment question is whether the host complied properly with §512(g): was the content owner given notice and an opportunity to counter? If the host acted without giving that chance, the skill treats it as a separate issue with the host, not with the sender of the takedown. The triage memo records the answer on its own line, "Host compliance with §512(g)", apart from notice defects and sender credibility.